Pulling findings together from several sources, writing reports on them and making recommendations that stay consistent are all tasks Claude can help with once the underlying material sits in one place. That material might be a review of competitors, data from user research and feedback from customers. The place to gather it in Claude is a project, a dedicated workspace with its own knowledge base of uploaded files, set up here for research support.